The Scopes tab of an app in Zoom Marketplace is where OAuth scopes for a Zoom App are added, according to the zoom-apps-sdk skill in the partner-built Zoom plugin from Anthropic's knowledge-work-plugins repository. The skill attaches two warnings. If a required scope is missing, the Zoom Apps SDK capability that depends on it either fails silently or throws an error. Adding new scopes also means that users must re-authorize the app.